Server-managed settings are not covered by Claude Code's example HIPAA settings files, `settings-hipaa.json` and `managed-mcp-hipaa.json`. According to the README for those files in the anthropics/claude-code repository, an organization that also uses server-managed settings should have an Owner add the same keys there. The file should still stay on each computer, because Cowork (local mode) reads only the managed settings on the computer.